**ListMemoryVersions (Claude Managed Agents)**

ListMemoryVersions returns the memory versions of one memory store in Claude Managed Agents (beta). A memory store holds persistent memory across sessions, and its memory versions are the immutable snapshots taken at each mutation of a memory. Results are ordered newest-first.

```
GET /v1/memory_stores/{memory_store_id}/memory_versions
```

The path identifies the store through `memory_store_id`.